A script that takes its Claude API credential straight from the `ANTHROPIC_API_KEY` variable gains nothing from a browser sign-in, because the sign-in stores a profile and the script never looks at profiles. SDK code is different: it discovers the stored OAuth profile by itself, so `Anthropic()` with empty parentheses is enough, and further commands of the Anthropic CLI (`ant`) need no extra setup either. The command that creates this automatically discovered profile is `ant auth login`.